**Q: After I re-enable a Claude API key through the organization API, what status should I look for? My script checks for "enabled" and never matches.**

Look for `active`. When the Enable API Key endpoint (`POST /v1/organizations/api_keys/{api_key_id}/enable`, part of the beta organization API) turns a disabled key back on, the key's `status` field becomes `active`. The endpoint is named "enable", but the resulting status value is a different word, which is why your comparison fails.

A successful 200 response includes this field in the returned key object:

```json
"status": "active"
```

Change your script to compare `status` with `"active"`. This applies to keys that were disabled. Archived or expired keys can't be turned back on, and a disabled Admin API key can be re-enabled only in the Console.